To feed a houseplant-advice app fresh information, its developer wrote a scraper that dumps search results into files before each agent run. He built it because his agent, hosted on Amazon Bedrock, has no built-in way to look things up online.

The gap is real. Amazon Bedrock offers Claude Managed Agents in beta for all models, but the built-in `web_search` tool, which searches the web for information, is not available there. A supported route exists, though: an agent can use AWS's Web Search Tool through Amazon Bedrock AgentCore Gateway. With that tool connected through the gateway, the agent can do its own searching about pests or watering, and the pre-run dump of results is no longer the only option.

This route is for web search. The built-in web fetch tool, `web_fetch`, which retrieves content from a given URL, is also unavailable on Amazon Bedrock.